The platform team at a ferry operator has a fresh Kubernetes cluster and wants it to share the job of connecting Claude to the sailing-schedule tools. A developer's first idea was to run the deployment again from the folder used for the original cluster.

Adding a cluster to an existing Claude Enterprise MCP tunnel follows three steps, after reading the best practices for several installs:

1. Meet the Helm prerequisites, including an IP allowlist entry for the new cluster and its outbound connections.
2. Choose `gateway.replicaCount` (2 by default) for each cluster so that all installs total at most three tunnel clients, and apply any changed count in existing clusters.
3. From a new directory, follow the Helm setup from start to end with the chosen count.

Some setup steps differ for another install of an existing tunnel, and the Helm setup marks each of them.